# Troubleshooting: an MCP tunnel's page doesn't match the normal upgrade

Steps for the wrong starting point can cut off a Claude Enterprise MCP tunnel. When a tunnel runs an unsupported release or needs a newer one, inspect its page under **Organization settings > Tunnels** in claude.ai before running any command.

**Symptom: the page lacks both a Connect tokens section and a banner.**
The tunnel belongs to the research preview, and the organization has no access to MCP tunnels. Request access from your Anthropic account team. Once it is granted, check the page again and choose a path from what it then shows.

**Symptom: a banner reads "This is a beta tunnel".**
Either Helm chart 2 (or earlier) or the research preview's Docker Compose file is running. An in-place upgrade isn't possible, so set up a replacement tunnel. Don't deploy chart 3 over a research preview install of chart 2. Argo CD and applied `helm template` output offer nothing to stop chart 3 from replacing the old install, so check the version of the install that a command names.

**Symptom: the page says "Use connect tokens for this tunnel" or shows a Beta token.**
Find out which release is installed. A `3.0.0-alpha` chart release has its own alpha upgrade procedure. If the tunnel already moved from alpha to release 3.0.0 or later, use the normal upgrade to a new release.

**Symptom: a Beta badge appears, and the path is unclear.**
The badge doesn't distinguish a tunnel that needs replacement from one with an alpha history. Use the banner or the token to choose.